**Q: What are those six question marks at the end of the secret ARNs in the Claude apps gateway IAM policy? Can I swap them for `*`?**

Leave them in place. AWS Secrets Manager appends six random characters to a secret's ARN, and `-??????` matches exactly those six. A `*` is broader: in an account shared with other workloads, it would match other secrets too. The secrets-read policy in the Claude apps gateway AWS example lists one ARN for each secret:

```json
"Resource": [
  "arn:aws:secretsmanager:${AWS_REGION}:${ACCOUNT_ID}:secret:gateway-jwt-secret-??????",
  "arn:aws:secretsmanager:${AWS_REGION}:${ACCOUNT_ID}:secret:gateway-oidc-client-secret-??????",
  "arn:aws:secretsmanager:${AWS_REGION}:${ACCOUNT_ID}:secret:gateway-postgres-url-??????"
]
```

The statement allows `secretsmanager:GetSecretValue` and `secretsmanager:DescribeSecret` on these resources, and on ECS it is attached to the execution role `claude-gateway-execution`.